`eval` and `sh -c` run a string as shell code, so they need special handling in a wrapper script or `command` hook for a Claude Code self-hosted runner. Never substitute a runner-provided value into such a string, even inside quotes. Let the string reference the variable instead, as the single-quoted example does:

```bash
sh -c 'echo "${CLAUDE_CODE_REMOTE_SLACK_THREAD_URL:-}"'
```

Runner values can contain characters that a shell acts on. Self-hosted environments are in public beta on Team and Enterprise plans.